A freelance scripter has her settings lines in a shell variable, but some values come back wrapped in quotation marks and her comparisons fail. She wants one clean value per field.

The hook scripts of the Claude Code plugins multi-agent-swarm and ralph-loop handle this with a short pipeline over `FRONTMATTER`, the variable holding the YAML lines from their `.local.md` settings file. `grep` finds the line that starts with the field name, and `sed` removes the name and any spaces after the colon. For string fields, a second `sed` strips surrounding double quotes, since YAML allows both `field: value` and `field: "value"`.

```bash
AGENT_NAME=$(echo "$FRONTMATTER" | grep '^agent_name:' | sed 's/agent_name: *//' | sed 's/^"\(.*\)"$/\1/')
ITERATION=$(echo "$FRONTMATTER" | grep '^iteration:' | sed 's/iteration: *//')
```

The first line comes from multi-agent-swarm. The second, from ralph-loop, omits the quote-stripping step.